**makebox-crm-calendar-sales**

`makebox-crm-calendar-sales` is part of the AI CRM by MakeBox plugin listed in the Claude marketplace. It reviews four kinds of MakeBox CRM content: calendars, appointments, sales opportunities and pipelines. The listing ties this review to an authorized location. CRM is short for customer relationship management, and the plugin works with such a location through MakeBox MCP.